For a Windows GUI app built on the Zoom Video SDK, the task is to confirm that a message loop is running rather than to add one. Callbacks depend on messages being retrieved and dispatched, and such apps already have code for that: `while (GetMessage(&msg, NULL, 0, 0)) { TranslateMessage(&msg); DispatchMessage(&msg); }`. According to the Zoom plugin for Claude, this holds for GUI applications that use standard `WinMain`, with the warning to make sure the loop is running.